**Q: How do I answer a compliance review case on Google Cloud, the Anthropic-managed setup? I can't work out the URL or the auth.**

On Google Cloud (Anthropic managed), the beta Respond to Review Case endpoint sits on `claude.googleapis.com`, under a path that includes your project. The bearer token comes from `gcloud auth application-default print-access-token`:

```bash
curl https://claude.googleapis.com/v1/projects/$ANTHROPIC_GOOGLE_CLOUD_PROJECT/locations/global/claudeOrganization/invoke/v1/compliance/review/cases/$CASE_ID/respond \
    -H 'Content-Type: application/json' \
    -H 'anthropic-version: 2026-10-21' \
    -H "Authorization: Bearer $(gcloud auth application-default print-access-token)" \
    -d '{
          "determination": "no_violation"
        }'
```

`$CASE_ID` holds the case's ID in the form `rvc_...`. This example concludes that the flagged messages violated no policy. Sending it closes the case for good, since closed cases can't be reopened.